# Staging versus sending in the marketing-campaigns skill

The GitHub repository anthropics/commerce-agents contains a merchant agent, built on Claude, that a business's staff use to run the back office. One of its skills, defined in `merchant-agent/skills/marketing-campaigns/SKILL.md`, handles campaigns and ads. Its scope has four parts: drafting campaigns as staged drafts (acquisition and seasonal pushes, win-backs, pre-arrival, presale and last-call sends), choosing audiences and placements by intent, allocating budget across campaigns, and reviewing results with their attribution caveats. Listing copy and questions about overall performance do not call for it.

The skill divides the work between the agent and the host, meaning the business's own software around the agent. A review only reads campaign figures. A draft, a copy change or a budget move is staged, which means it waits for a person to approve it. Scheduling, sending and spending take place in the host's campaign system after that approval, and the skill instructs Claude to say this whenever it hands over a change.

All three kinds of change go through one tool, `stage_campaign`. When the change concerns a campaign that already exists, the id has to be one that `get_campaign_performance` returned.

One guardrail applies to staging: the campaign budget cap set by the deployment. The alternative the skill has Claude offer is the same send at the cap.

The division of labor continues after the change is applied. At that point the skill directs Claude to report where the send now sits in the host's campaign system, while the send date and the spend remain that system's to carry out.